An engineer auditing a game studio's quest-dialogue pipeline finds that it calls Claude Sonnet 4.6 with a manually chosen token allowance for reasoning. The calls succeed, so the question is whether anything needs to change.

The pipeline uses extended thinking, written `thinking: {type: "enabled", budget_tokens: N}`. The Claude API still accepts it on three models that also support the newer approach: Claude Opus 4.6, Claude Sonnet 4.6, and Claude Mythos Preview. It is deprecated on the two Claude 4.6 models. On all three, developers should consider moving to adaptive thinking, `thinking: {type: "adaptive"}`, which lets Claude determine when and how much to think and reliably performs better in Anthropic's evaluations.

The studio's requests are valid today. Planning the move is still sensible, since Claude 4.7 and later models return a 400 error for `budget_tokens`.